A developer at a restaurant-inventory company finds that the agent which reconciles supplier orders each dawn has stopped, although nobody on the team switched it off. A colleague recently archived some old environments and vaults.

The dawn job is a scheduled deployment in Claude Managed Agents (beta), which creates a session at each cron trigger. If session creation hits an unrecoverable error, such as an archived environment or an archived vault, the trigger records a failed deployment run and pauses the deployment.

The cause can be read from the deployment itself, because `paused_reason.error.type` mirrors the `error.type` of the failed run. A manual pause looks different: `paused_reason` is `{"type": "manual"}`. For an archived environment, the failed run carries an error like this:

```json
{
  "type": "environment_archived_error",
  "message": "environment `env_01abc` is archived"
}
```